A practice set made only of whole numbers does not cover a standard about rational numbers. When the standard, or the lesson's SWBAT goal, mentions rational numbers, fractions or decimals have to appear in one or more required problems. Gaps in coverage are meant to be easy to spot, so the plan says a single time which problem, counting the exit ticket, presents each structural case of the standard. Both requirements are coverage rules from `references/math.md`, the math file of Anthropic's `k12-lesson-plan-creation` skill for Claude for Teachers.